The tunnel's page in claude.ai, opened from **Organization settings > Tunnels** (https://claude.ai/admin-settings/tunnels), has a **Connect tokens** section where new credentials for a Claude Enterprise MCP tunnel are created. An Owner or Primary Owner does this. Each token needs its own name, so the Owner adds the date to it. The token value appears once, and the Owner passes it through a secrets manager to the person who operates the installs.